Fatima supports a team of developers, and one of them reports that their unattended Claude Code tasks are acting strangely. She wants to inspect whatever process is hosting those tasks and watch what it records while the developer reproduces the problem.

That process is the supervisor, which hosts Claude Code background sessions, the ones shown in agent view (research preview). Two commands expose it:

```bash
claude daemon status
claude daemon logs
```

`claude daemon status` prints the supervisor's state, version, socket directory, and worker count. `claude daemon logs` follows the supervisor's log file, `~/.claude/daemon.log`, printing new lines as they arrive. It keeps running until Fatima presses `Ctrl+C`, so she leaves it open in one terminal while the developer works in another. For the recent output of a single session, the command is `claude logs` instead.